Translators at a subtitling agency relied on a library of stored prompts in the Claude Console, each with fill-in slots for language and tone plus test runs for quality. In July 2026, their developer assumed that everything would appear in the newer tool once the old one closed.

The July 17, 2026 sunset notice for the legacy Workbench (platform.claude.com/workbench) said otherwise. Saved prompts, variables and evals were not supported in the updated Workbench at platform.claude.com/playground, and access to the legacy version was ending on August 17, 2026.

Export was the way to keep the material. Any data worth keeping could be exported from the banner and under **Organizational Settings**, after which the agency could store the prompts in its own repository. On August 18, 2026, Workbench became playground, which supports every Messages API parameter and shows the full SDK request and API response for each run.